**Q: Can my backend drop a note into an agent's memory on its own, or does the agent have to be the one that writes it?**

Your backend can write it. Claude Managed Agents memory stores (beta), which hold what an agent keeps between sessions, can be managed directly through the API. Send `POST /v1/memory_stores/{memory_store_id}/memories` with a `path` that says where the memory lives in the store and the `content` to save there. With the Python SDK, where `store` is an existing memory store:

```python
mem = client.beta.memory_stores.memories.create(
    store.id,
    path="/preferences/formatting.md",
    content="Always use tabs, not spaces.",
)
```

The call creates a memory at `/preferences/formatting.md`. Keep `mem.id`, because retrieve, update and delete address the memory by its ID. Create never overwrites, so later changes to this entry go through update.